**Q: I found a RUNBOOK.md in the websockets folder of the Zoom plugin for Claude. Does every skill need one of these to be valid?**

No. The file at `skills/websockets/RUNBOOK.md` is the "WebSockets 5-Minute Preflight Runbook," part of the partner-built Zoom plugin in the anthropics/knowledge-work-plugins GitHub repository. It describes itself as an operational convention that is recommended, not a required skill file. The standard entrypoint for an agent skill is `SKILL.md`, which the runbook notes also serves as a navigation convention for larger skill docs.

The runbook has a narrower job. You use it before deep debugging, and it is meant to catch common Zoom WebSockets failures quickly.